**`SDKStatusMessage` in the TypeScript Claude Agent SDK**

`SDKStatusMessage` is the type the TypeScript Claude Agent SDK gives to the `system` message with subtype `status` that reports a permission mode fallback. A session in auto mode (`auto`), where a classifier model reviews actions, falls back to `default` mode if it is switched to a model auto mode doesn't support. The `SDKStatusMessage` sent at that point has `permissionMode` set to `"default"`. Claude Code v2.1.299 or later is required for the fallback.